**Is the memory tool Opus-only, and does Anthropic hold the files?**

*I thought it was limited to the largest Claude models and that memories lived on Anthropic's servers.*

Neither is the case. The memory tool, which lets Claude keep files across conversations, is available on every model, including `claude-haiku-5-5`, `claude-sonnet-5-6` and `claude-opus-5-6`. Storage is client-side: Claude requests file operations, your application runs them on infrastructure you choose, and you control data retention for those files. The tool is eligible for HIPAA readiness. It is eligible for zero data retention too, with one condition: restrictions apply to Covered Models. These eligibility terms apply to the `/v1/messages` endpoint with the `memory` tool.